**Artifact snapshots in `vN/`**

An artifact snapshot is a complete copy of the thing being tuned, taken after a round's change is applied. In the `/claude-api hillclimb` loop, which improves a Claude-powered app against a fixed eval, that thing may be a system prompt, a skill file or whatever else is under iteration. The copy goes into the round's directory `vN/` alongside the round's patch, under a name such as `vN/skill.md`. It lets anyone inspect that round by itself with no patches to replay.